A retail group has grown by acquisition, and its staff sign in with addresses on three different email domains. Amara, the systems administrator, is preparing the managed Claude app for iPhones and assumes that everything needed for Microsoft login can be switched on from her own admin consoles.

One step for Claude for Intune happens on Anthropic's side. Claude for Intune is the managed version of Claude for iOS for Enterprise plan organizations that use Microsoft Intune, and it accepts Microsoft sign-in only. Before employees can sign in, Anthropic has to enable Microsoft sign-in for the organization's email domains.

To arrange this, Amara contacts her Anthropic account team or support and tells them which email domains employees use to sign in. Since her staff sign in from three domains, she names all three in the request and holds the rollout until they are enabled.